"Moving beyond individual product searches toward a more connected and inspiration-led experience" is how J.Crew's challenge to the traditional model of online shopping was described when its Claude-based AI stylist, Style Advisor, launched on November 12, 2026. The same statement said that working with Anthropic is how J.Crew is bringing decades of styling, merchandising and creative expertise together. The speaker was J.Crew Group's Chief Executive Officer, Libby Wadle.